An agent streams a call to an MCP tool, the arguments stop short, and the turn ends in a refusal with no second model involved. The Claude API's server-side fallback beta behaves this way on purpose, and the same holds for client and server tools. A token for retrying on your side may accompany the refusal. Had the request been non-streaming and schema-free, the retry would have run, and the fallback model could have called tools. The deciding condition is a tool-use block still open in a stream.